**Any built-in resume helpers in the Anthropic Ruby SDK?**

Version 2.25.0 of the Anthropic Ruby SDK, released on 2026-12-22, added two. The first was a middleware named `BetaAutoResumeMiddleware`. The second was a change to threads, which gained the ability to resume a turn from its token.

Both shipped in the same release as the SDK's support for resumption, the beta feature that continues a response that stopped at a limit. Resumption itself is used by sending the `resumption-2026-10-08` beta and enabling `resumption`. To get the middleware or the thread feature, you need 2.25.0 or later.